Batch Processing is a Claude API operation with endpoints of its own and a request format of its own. Results are obtained by polling, which means that the client checks back with the API for them. An integration therefore has three things to get right: calling the batch endpoints, shaping its requests in the batch format, and running the polling step that retrieves the results.